**New to OCSF here. Some attributes, like the product name and `type_uid`, don't seem to come from any field in a Security posture activity. What do I put there?**

Those values are set by your pipeline. When you convert a Compliance API Security posture activity to the Open Cybersecurity Schema Framework (OCSF) 1.6.0, three constants appear on every event:

```json
{
  "metadata": {
    "version": "1.6.0",
    "product": { "vendor_name": "Anthropic", "name": "Compliance API" }
  }
}
```

The `type_uid` attribute is calculated from two others, the event class and the operation: `class_uid * 100 + activity_id`. For instance, an attestation event in the Entity Management class has `class_uid` `3004`. With `activity_id` `1` (Create), the arithmetic is 3004 × 100 + 1, which gives a `type_uid` of `300401`.